Accessor methods on a request union struct in the Anthropic Go SDK, such as `GetOwner()` in the illustration below, give access to the union's subproperties. A request union is a struct with one `Of`-prefixed field per variant. These methods return a pointer to the value if it is present, so you check for nil and can then mutate the value through the pointer. Here `animal` is an illustrative `AnimalUnionParam` with its `OfCat` variant set:

```go
if address := animal.GetOwner().GetAddress(); address != nil {
	address.ZipCode = 94304
}
```